An architect planning a company-wide Zoom integration needs to know whether the reference material in her team's Claude plugin stops at meetings or reaches the rest of the platform.

The `build-zoom-rest-api-app` skill, part of the Zoom plugin in the anthropics/knowledge-work-plugins repository, describes its `references/` directory as "39 files covering all Zoom API domains". It arranges them in five groups: Core APIs, Communication, Infrastructure, Advanced and Additional API Domains. Meetings sit under Core APIs, Team Chat under Communication, Zoom Rooms under Infrastructure, GraphQL (beta) under Advanced, and products such as Contact Center under Additional API Domains.

The skill also says most domain files in `references/` are aligned to Zoom's official API Hub `endpoints.json` inventories, and that they should be treated as the local source of truth for finding methods and paths. She can pick a group first, then open the file for the domain she needs.